Async tools in Claude Managed Agents (beta, header `managed-agents-2026-04-01`) can be combined with eleven other session features: permission policies, session budgets, subagents and advisors, workflow runs, defined outcomes, MCP servers, self-hosted sandboxes, session webhooks, web fetch, scheduled deployments and OpenTelemetry spans. All eleven are supported. Two of them come with a caveat to plan for. A self-hosted sandbox needs its worker updated first, and with session webhooks, a call might get no webhook.